# Learning to work with AI: the general courses in Claude Academy

Claude Academy, at academy.claude.com, collects three kinds of material: use cases, tutorials and courses. Its "All resources" page, academy.claude.com/all, puts every item in one list, 331 resources in total. Some of the courses are about a single Anthropic product, and others are about working with AI in general.

One of the general courses deals with the technology itself. "AI capabilities and limitations" (13 lessons, 1 quiz, 3.5 hours) sets out to give the learner an accurate mental model of what large language models can and cannot do. Its topics are next-token prediction, knowledge, working memory, steerability and context limits.

A second deals with the person's side of the collaboration. "AI Fluency: Framework and foundations" (14 lessons, 1 quiz, 4 hours) teaches how to work with AI effectively, efficiently, ethically and safely. It does so through the 4D framework, named for its four parts: Delegation, Description, Discernment and Diligence.

The AI Fluency series then branches by profession. People who ship solutions have "AI Fluency for builders" (9 lessons, 1 quiz, 3 hours), which aims to raise impact and efficiency while the builder still owns the full arc from problem to shipped solution. Creative professionals have "AI Fluency for creative work" (8 lessons, 1 quiz, 5 hours), about making intentional, analysis-driven decisions on AI use in their practice while protecting what makes the work theirs. Scientists have "AI Fluency for Scientists (beta)", a structured program of 40 lessons over 3 hours on approaching their work in an AI-fluent way. That course is labeled beta and lists no quiz.